Oluwaseun's data team works in a Google Cloud project and signs in through `gcloud`. He needs to halt a job that is reorganizing an agent's memory, and he can't tell where the project and workspace go in the request.

On Google Cloud (Anthropic managed), both belong in the URL. The job is a dream from the research-preview Dreams API, and its cancel path follows `/invoke` on `claude.googleapis.com`:

```bash
curl https://claude.googleapis.com/v1/projects/$ANTHROPIC_GOOGLE_CLOUD_PROJECT/locations/global/workspaces/$ANTHROPIC_GOOGLE_CLOUD_WORKSPACE_ID/invoke/v1/dreams/$DREAM_ID/cancel \
    -X POST \
    -H 'Content-Length: 0' \
    -H 'anthropic-version: 2026-10-21' \
    -H 'anthropic-beta: dreaming-2026-04-21' \
    -H "Authorization: Bearer $(gcloud auth application-default print-access-token)"
```

The location segment is `global`, the POST body is empty, and the bearer token comes from `gcloud auth application-default print-access-token`. Oluwaseun's request stops the dream if it is `pending` or `running`. A dream that has `completed` or `failed` returns a 400 error.